**What details can Crustdata fill in on a person or a company?**

Enrichment, meaning the addition of details about a person or business, comes in two forms in the Crustdata plugin for Claude. For people, the plugin returns work emails and phone numbers, along with full work history and education. For companies, it returns data such as industry, headcount growth, funding rounds, investors, tech stack and web traffic. Those company fields are given as examples in the plugin's Claude marketplace listing, which introduces them with "such as".